A newer AI model was released this week, and portfolio managers are pressing the firm's platform lead to move over at once. He wants a rule for deciding. Anthropic's guide "The AI investment firm" describes the practice at leading firms: switch to a new model once it matches the current one on evals, which are scored tests built from the team's real work. When a new model is released, firms run the same evals and compare its work with the current model's. If the scores hold, they upgrade. If the scores drop, they adjust the instructions and skills (the written methods that Claude follows) and test again, continuing until the new model meets or exceeds the performance of its predecessor. The platform lead's answer to the managers depends on those scores.